**Can a system message sit between `tool_use` and `tool_result`? I need to switch modes mid-loop.**

It belongs after the tool result. On a Claude model with preserved thinking that accepts system messages, the sequence is the assistant turn with its `thinking` and `tool_use` blocks, the user message carrying the `tool_result`, and then your operator instruction:

```json
[
  {
    "role": "assistant",
    "content": [
      { "type": "thinking", "thinking": "", "signature": "..." },
      {
        "type": "tool_use",
        "id": "toolu_01",
        "name": "run_tests",
        "input": { "path": "tests/" }
      }
    ]
  },
  {
    "role": "user",
    "content": [
      { "type": "tool_result", "tool_use_id": "toolu_01", "content": "2 failed, 48 passed" }
    ]
  },
  { "role": "system", "content": "Plan mode is off. You can edit files." }
]
```

Breaking the placement rules gets a 400 error from the Claude API. Leave the message there afterward. Claude Opus 5.6 might ignore a decision or handoff note after tool results unless it starts with an introducing line.